The developer of a museum guide app keeps seeing `organization_binding_mismatch` in Claude API responses, with the preserved-thinking beta header on. She flips `prefix_mismatch_behavior` from `"drop_block"` to `"error"` and back, and the entries keep coming.

That setting governs edited histories, and nothing was edited here. The app runs Claude Sonnet 5.5, whose thinking blocks (stored reasoning sent back with later turns) belong to the account that produced them or a linked one. Her evening traffic goes through a second, unlinked account, so those blocks are dropped while the requests succeed. This is routing between accounts, and `prefix_mismatch_behavior` has no effect on it.

The fix is in the routing: send each conversation from its original or a linked account. Blocks from models earlier than Claude Sonnet 5.5 are not subject to this binding.